**Q: No Homebrew on my Linux server. Is there another way to get the `ant` CLI?**

Use the curl installer. Anthropic's `ant` CLI, which you use to sign in and to run CLI examples for the Claude Managed Agents beta, installs with one command on macOS, Linux or Windows Subsystem for Linux (WSL):

```bash
curl -fsSL https://platform.claude.com/install/ant.sh | sh
```

Homebrew is the option listed for macOS, where the formula comes from Anthropic's tap:

```bash
brew install anthropics/tap/ant
```

Mac users can pick either of the two commands. A third route, installing from source with `go install`, requires Go 1.26.11 or later.